Elena's reporting pipeline asks Claude Code for a very long output. One request, sent without streaming, times out, gets sent again and times out again, repeating while the analyst waits for an error she already expects.

The repetition has a simple cause: a response from Claude that takes longer than the timeout to generate will time out on every re-send. `CLAUDE_CODE_NONSTREAMING_TIMEOUT_RETRIES` limits how many times Claude Code re-sends a non-streaming request that times out. When the limit is reached, the request fails. The variable is unset by default, and a low number such as `0` makes the failure come sooner:

```bash
export CLAUDE_CODE_NONSTREAMING_TIMEOUT_RETRIES=0
```

Elena's pipeline has to run Claude Code v2.1.285 or later to use it. The variable governs the number of re-sends and not the length of each attempt's timeout.